The Voila API plugin's listing in the Claude plugin marketplace suggests five prompts to try after installation:

- "Create a shipment using Smart Shipping to a UK address"
- "How do I set up webhooks for tracking updates?"
- "Show me how to authenticate with the Voila API"
- "List available courier services and pricing for my parcel"
- "Help me integrate Voila with Mintsoft"

Smart Shipping is the workflow with automatic courier selection, and Mintsoft is one of the third-party platforms that the plugin documents.